A podcast editing tool asks Claude to start a long transcription job. Claude says the job is underway and finishes its reply without requesting anything else. When the transcript is ready, the developer is unsure how to hand it over.

Async tools on the Claude Messages API cover this case. The call was first answered with `status: "running"`, and Claude then ended its turn (`stop_reason` `end_turn`) without calling `wait`, the tool it otherwise uses to pause for results. No wait call needs an answer. The application waits until one of the running calls has a result, then sends a `user` message with the late results:

```json
{
  "role": "user",
  "content": [
    {"type": "tool_result", "tool_use_id": "toolu_01", "content": "Job 12 finished. Transcript saved."}
  ]
}
```

Claude's response can call tools or end the turn again, so the loop handles both.